The beehiiv connector, according to its listing in the Claude marketplace, lets Claude plug directly into a user's beehiiv workspace. The listing states that Claude has access to the "entire beehiiv ecosystem" and names podcasts, automations, segments, products and monetization data among the areas covered, with more beyond those. It presents the benefits as deeper insights, more tactical support for the user's business and streamlined operations.